**`WorktreeRemove` failure during a background-session delete**

If a Claude Code `WorktreeRemove` hook exits non-zero while you are deleting a background session, and the directory at `worktree_path` still exists afterward, the removal fails and the session stays as well. Agent view shows a refusal message with three pieces of information: how the hook ended, such as `exited 1`; a quote from the start of the hook's stderr; and whether deleting the session again removes the directory anyway.